**Q: I've been browsing anthropics/financial-services and found `statement-auditor` both as a Cowork plugin and as a folder under `managed-agent-cookbooks`. I assume these are built from the same source and just deployed differently. Is that right?**

Yes. The `statement-auditor` directory under `managed-agent-cookbooks` shares the same source as the `statement-auditor` Cowork plugin. The directory is the Managed Agent cookbook for `POST /v1/agents`.

This follows a pattern across Anthropic's financial-services repository, where every agent ships two ways: as a Cowork plugin that analysts install, and as a Claude Managed Agent template that a platform team deploys behind its own workflow engine. Each cookbook directory is a deploy manifest that references the canonical system prompt and skills from the matching plugin.